Eight reads and five `stage_*` methods make up the larger part of what a deployment writes when it implements the backend for the merchant agent, the Claude-based back-office agent in the anthropics/commerce-agents repository. Alongside them come `get_pending_changes`, `apply_change` and `discard_change`. A deployment may leave out `execute_analysis_query`, `get_analysis_schema` and `get_merchant_context`, because these three are optional. All of these methods belong to one interface in the `merchant_agent` package's `backend.py`, and its name is `MerchantBackend`.